**Q: I swapped `client.completions.create` for `client.messages.create` in Python and left `max_tokens_to_sample=256` and my stop strings alone. Is that enough for those two arguments?**

Only for the stop strings. In the `anthropic` Python SDK, the Messages call names its token limit `max_tokens=`, while `max_tokens_to_sample=` belonged to Text Completions, which 1.x removed. Change `max_tokens_to_sample=256` to `max_tokens=256` and keep the number. The `stop_sequences=` argument has the same name on both calls, so it carries over as written.

```python
message = client.messages.create(
    model="claude-opus-5-6",
    max_tokens=256,
    stop_sequences=["END"],
    messages=[{"role": "user", "content": "List three rivers, then write END."}],
)
```

The old `prompt=` string also has to become a `messages` list, as in this example.